Files, documents, and records that a server makes available for Claude to access all fall into one category of the Model Context Protocol (MCP), Anthropic's open standard for connecting AI applications with tools and data sources. MCP calls such data resources. The term covers what Claude can access, whereas an action Claude performs, like creating or modifying something, is exposed by the MCP server as a tool.